Automated sync in Argo CD pushes each edit out immediately, which conflicts with the Claude Enterprise procedure for correcting an MCP tunnel's domain or ID, where the edited value is deployed only later. Turn automated sync off first. Also write down the current value of `setup.skip` and set it to `false`. After that, edit `tunnel.domain` or `tunnel.id` in the Helm values. If the tunnel is a research preview tunnel, confirm that it runs release 3.0.0 or later, since earlier releases aren't covered.